# Two ways to attach a custom header, compared (Anthropic PHP SDK)

Suppose a PHP service wants its own header on traffic to the Claude API. The SDK accepts it as a request option or through middleware.

**As a request option.** `Anthropic\RequestOptions` carries additions that the typed methods do not document, and it works with any endpoint. `extraHeaders` holds headers, while `extraQueryParams` and `extraBodyParams` hold query and body values. Keys use the API's own spelling, for instance `max_tokens`.

```php
use Anthropic\RequestOptions;

$message = $client->messages->create(
    maxTokens: 1024,
    messages: [['role' => 'user', 'content' => 'Hello, Claude']],
    model: 'claude-opus-5-6',
    requestOptions: RequestOptions::with(
        extraHeaders: ['my-header' => 'value'],
    ),
);
```

A name that collides with an existing header wins, even against a default set by the SDK. Certain headers are exempt. `Authorization` is one when the token comes from a CLI sign-in or Workload Identity Federation, because the SDK then sets it itself. Betas belong in the `betas` parameter of a beta method, not in a hand-written `anthropic-beta` header.

**As middleware.** Middleware is code that runs around each HTTP request, which suits a value computed at send time.

```php
use Anthropic\Middleware;
use Psr\Http\Message\RequestInterface;
use Psr\Http\Message\ResponseInterface;

final class TracingMiddleware implements Middleware
{
    public function handle(RequestInterface $request, \Closure $next): ResponseInterface
    {
        return $next($request->withHeader('x-trace-id', bin2hex(random_bytes(8))));
    }
}

$client = new Client(requestOptions: ['middleware' => [new TracingMiddleware()]]);
```

Editing a request at this stage does not spoil its signature. Refreshing access tokens and signing or authorizing requests to cloud platforms take place inside the innermost `$next`, the closure that finally sends the request. The signature is thus computed after `x-trace-id` was added, and computed anew on every further call to `$next`.

| | `extraHeaders` | Middleware |
|---|---|---|
| Form | Array of names and values | Code |
| Shown above for | One call | Every request of the client |